Nothing has to be wrong with an API key for the Claude API to turn a request down. Code running in a `limited` cloud sandbox can get 400 or 403 on calls such as validating an `mcp_oauth` vault credential or changing a memory store, because those calls are restricted from that kind of sandbox. The restrictions belong to Claude Managed Agents, which is in beta and uses the beta header `managed-agents-2026-04-01`.